During planning at a regional newspaper, an editor asks how soon Claude can search the photo archive, which is exposed by a Model Context Protocol (MCP) server on the newsroom's private network. Two routes are on the whiteboard: reporters asking in claude.ai, or a captioning tool that a developer would build with the Messages API.

Both routes would use an MCP tunnel, the path that lets Claude reach a private MCP server, but its status differs by product. In Claude Enterprise, which covers organization members working in claude.ai, MCP tunnels are available, and access comes from the Anthropic account team. On Claude Platform, which covers apps and agents built with the Messages API or Managed Agents, they are in research preview, and access to the preview has to be requested.

Pursuing both routes means getting access and setting up a tunnel in each product.